**Turning the analysis into a shareable recommendation**

After a vendor comparison is finished, the choice and its trade-offs often have to be explained to a CFO or to colleagues. Writing that up manually can be skipped by continuing the same chat with Claude. A follow-up prompt asks for costs compared, the reasons one vendor fits best, what passing on the others sacrifices, and the points to negotiate before signing, with tables or charts where needed. Claude delivers this as a decision memo.